Moments after asking Claude Code to start a full regression build, Diego realizes he named the wrong branch. Claude has already moved on to other edits, and he needs to find the build and halt it.

The build is running as an MCP task, a long job that a Model Context Protocol (MCP) server executes itself. Once the server has accepted the job, Diego can see or stop it from the interface he is using. In the VS Code extension, that place is `/tasks`. In a local desktop app session, it is the **Background tasks** pane.

Stopping asks the server to cancel, though the server may still finish the job.

MCP tasks in both places need Claude Code v2.1.331 or later and a session that fetches feature flags. A claude.ai connector in the desktop app additionally needs Claude Desktop v18.57950.2 or later.